A solo developer runs a language-practice app in which chats with Claude stretch over many turns. He wants each new turn to reuse everything processed so far, and he would prefer not to reposition a marker by hand on every call. The marker is the cache breakpoint used by prompt caching, the feature that saves the processed state of a prompt so that a request starting with the same prefix can read it back at a fraction of the full input price. Anthropic's guidance is to move the breakpoint as the conversation grows. On Claude Platform he can set automatic caching, which applies the cache breakpoint to the last cacheable block. As turns are appended to the conversation, the last cacheable block comes later in the request, and the breakpoint moves with it.